**Priority Tier stops at Claude Fable 5**

Priority Tier is supported for Claude Fable 5 and unsupported for Claude Fable 5.2. An organization holding a Priority Tier commitment on Claude Platform therefore can't count on that commitment for requests sent to `claude-fable-5-2`. Capacity for the newer model is a separate planning task, to be handled as part of the migration from `claude-fable-5`.